An automated markup cleaner on a community-theater scheduling site stripped attributes from the small logo in its Claude login and billing controls, and the developer must restore them. In the sample HTML for both Claude Platform OAuth buttons, the sign-in button and the Linked billing button, the Claude logo is an inline SVG that comes before the words. Its opening tags look like this, with the path data shortened to `...`:

```html
<svg xmlns="http://www.w3.org/2000/svg" viewBox="0 0 24 24" width="20" height="20" aria-hidden="true">
  <path fill="#D97757" d="..."/>
</svg>
```

The values to check are `viewBox="0 0 24 24"`, a `width` and `height` of `20`, `aria-hidden="true"`, and the fill color `#D97757` on the path. They are identical in both samples. Claude Platform OAuth is in beta, may change during the beta, and might not be suitable for production use.